**Automating workflows with Claude project instructions**

Project instructions in Claude, the directions applied to every chat within a project, can do more than set tone. They can also automate a workflow by pairing a trigger with an action. One example reads: "When I upload a meeting transcript, create a structured summary using this template." Writing instructions this way amounts to programming Claude's behavior for that particular project.